**How Claude Gets From Raw Text to Assistant**

A large language model, or LLM, is an AI language model with many parameters, trained on vast amounts of text. Such models can write human-like prose, answer questions, summarize material and do much else. Claude, built by Anthropic, is based on an LLM that has been fine-tuned and trained with reinforcement learning from human feedback (RLHF).

The first stage of building such a model is pretraining, in which the model learns from a large corpus of unlabeled text. Claude's underlying model is autoregressive: during pretraining, its task is to predict the next word of a document from the text that comes before it.

Next-word prediction alone does not produce an assistant. A model that has only been pretrained is not naturally good at following instructions or answering questions, and getting the desired behavior out of it often takes deep skill in prompt engineering. Fine-tuning and RLHF refine the pretrained model so that it becomes more useful across a wide range of tasks.

Fine-tuning means continuing to train a pretrained model on additional data. The model begins to represent and imitate the patterns and characteristics of that dataset, which makes the technique useful for adapting it to a particular domain, task or writing style. It also calls for care, because the choice of data can affect both the model's performance and its biases.